**Client secret or client assertions for a connector's server**

A client secret and client assertions from AWS, Google Cloud or Kubernetes are example ways for a connector's authorization server to authenticate as the developer's OAuth app. The need arises when the Claude Console app used for sign-up from a connector (beta) is a confidential client. In that case the app's client authentication also has to be set up so that it accepts the authorization server too.